**Q: My chat app has a Stop button and uses `BetaMessageThreadAsync` from the Anthropic Java SDK. If someone presses Stop and I cancel, can they send another message straight away, or is the thread stuck until the reply lands?**

With version 3.19.0 (2026-12-09) or later of the Anthropic Java SDK, on Java 9 or later, they can usually send right away. That release made canceling the future that `send` returns end the turn, on both `BetaMessageThreadAsync` and `StructuredBetaMessageThreadAsync`. Closing the stream of `sendStreaming` before its response arrives ends the turn too.

The messages that the turn added are dropped from the thread's `messages()`, and the next turn can be sent immediately. The exception is when the reply arrives at the same moment. Before 3.19.0, the turn stayed in progress until the response arrived, and the thread recorded the reply.